An alert-minded sysadmin at a regional bus operator spots `401` in a log and is about to restart the containers. The fleet-schedule MCP server was just added as a custom connector, reached through an MCP tunnel in Claude Enterprise on Docker Compose, and the dispatcher testing it hasn't finished signing in.

There is nothing to fix yet. In the `request completed` lines of the `mcp-proxy` log (the tunnel stack's proxy), `status` is the MCP server's response, and MCP servers behind a tunnel must require OAuth. A `401` that appears before the member has signed in to the connector is normal.

The meaningful check comes afterward. The dispatcher clicks **Connect** in claude.ai's connector settings, asks Claude to use a fleet-schedule tool, and the sysadmin looks for `200` or `202` on that call. A `401` on the signed-in test call itself isn't covered by this allowance and needs investigating.